Claude Sonnet 5 and Claude Fable 5 share a knowledge cutoff, the date up to which a model's training data runs. Both were trained on data up until January 2026. Claude Opus 5 differs from them, with data up until May 2026. Events or information from after January 2026 may be unknown to Claude Sonnet 5 and Claude Fable 5, so their answers on more recent topics may not be accurate.